`enforced_spend_limit_reached` is the Claude API error code for the monthly spend cap, and the Messages API returns it with HTTP 429. A branch for status 429, such as `anthropic.RateLimitError` in the Python SDK, also matches it. The code's own branch must therefore come first, following the rule that narrow cases precede broad ones. This example needs the latest SDK version:

```python
client = anthropic.Anthropic()

try:
    client.messages.create(
        model="claude-opus-5-6",
        max_tokens=1024,
        messages=[{"role": "user", "content": "Hello, Claude"}],
    )
except anthropic.EnforcedSpendLimitReachedError as e:
    print("Monthly spend cap reached:", e.api_message)
except anthropic.RateLimitError as e:
    print("Rate limited. Request ID:", e.request_id)
```